# Worked example: restoring retention on Kubernetes after a database restore

An operator runs self-hosted Claude Managed Agents on Kubernetes and rolls back to 0.18.0. That release refuses the migrated database, so the operator restores a backup. Before the rollback, they wrote down the `dispatcher.retentionDays` value from the sandbox values file, a limit of 7 days, and changed it to `0`. This turned off idle cleanup, which deletes `/workspace` files of sessions that have been idle past the limit.

**Day of the restore.** The operator restarts the port-forward and the workers that were stopped, starts a session, and asks the agent to run a command. It runs, so the clients are started. A failure would have meant troubleshooting the deployment instead.

**Days 1 to 7.** Cleanup stays off, because the usual idle limit hasn't yet passed since the restore. Idle sessions keep their files, and the operator watches disk usage.

**Day 8.** The wait is over, and 0.18.0 is later than 0.17.x, so cleanup can return. One session has been idle since before the restore. Its days with cleanup off count as idle time, so it is past the limit and could lose its files within minutes. The operator copies them first.

Next, the operator sets `dispatcher.retentionDays` back to the recorded value in the running release's sandbox values file and applies it from the 0.18.0 archive:

```bash
helm upgrade cma kubernetes/chart --namespace cma -f cma-values.yaml --wait
```

A deployment with several environments repeats this command for each, with its own Helm release name, namespace, and sandbox values file.